**Handover letter to the next owner of our Claude Tag automation**

You're inheriting the scripts that edit our Bundles through the Claude Tag API. It is a beta that only Claude Enterprise organizations can use, and every request needs `anthropic-beta: experimental-claude-tag-2026-10-21`. Here is where I go when something looks wrong.

For the question "why does this channel have that setting?", read what applies in the channel. You get each setting and where it comes from. For the question "what did that edit alter?", open the Claude Tag Activity Feed events, which show the settings that a change touched.

Two refusals can't be fixed by improving the scripts. Both involve domain entries, the items in a Bundle that allow or block hosts.

The first is `domain_read_only`. A script tried to update or delete a read-only entry, and the API won't do either. Someone has to edit or remove the entry in claude.ai.

The second is `credential_host_restricted` on a request to allow a host. Our organization blocks that host with an entry that the API can't change, for example a read-only entry or one in a Bundle that the API can't change. Either take the host out of the request or change the block entry in claude.ai.

In both cases the entry might not be listed in claude.ai. That is when you ask our Anthropic account team.

Keep the response body of a failed call before you rerun anything. It contains the `request_id`, which you should include whenever you contact support.